When an analyst closes a dashboard tab, the updates feeding it should stop. Kwame maintains that dashboard's Model Context Protocol (MCP) client, which reaches some servers over HTTP and others over STDIO, and he has been silently discarding unwanted messages instead of ending the feed.

In SEP-2575, the Final MCP proposal created 2025-06-18, such a feed is a `subscriptions/listen` subscription, and stopping it depends on the transport:

- **HTTP:** the client closes the SSE (server-sent events) response stream, which stops the subscription.
- **STDIO:** the client sends `notifications/cancelled` referencing the listen request's ID. The server MUST then stop sending notifications for that subscription.

STDIO needs the explicit message because it has one shared channel and no per-request stream to close. Kwame keeps each listen request's ID for this purpose. The proposal is a historical record; authoritative requirements live in the current MCP specification.